A media streaming company's converter drops any field it has no rule for and writes `null` wherever input is missing. It processes Security posture activities from Anthropic's Compliance API into Open Cybersecurity Schema Framework (OCSF) 1.6.0 events, and both habits depart from Anthropic's mapping.

Fields without an OCSF attribute belong in the event's `unmapped` object, each under its Activity Feed name, meaning the name it has in the activity as read from the Compliance API. This includes fields that the handler does not recognize, so unfamiliar data is carried along. An excerpt with sample values looks like this:

```json
{
  "unmapped": {
    "action": "attested",
    "actor": { "type": "user_actor" },
    "organization_id": "org_01JuY4bkwkH1x4PodBJaWmh2"
  }
}
```

For missing data, the rule is omission. When an activity field is absent or `null`, leave the matching OCSF attribute out of the event entirely.